**Removing a custom tool's policy on Amazon Bedrock**

On Amazon Bedrock, deleting a custom tool's permission policy from a Terraform configuration leaves the current value in place, although an edit or move of the list entry can reset it. Everywhere else, the same deletion returns the policy to its default of `always_allow`. The attribute with this behavior is `tools.custom.permission_policy` in the Anthropic Terraform provider's `anthropic_beta_agent` resource. Deleting the policy line below would keep `always_ask` on Amazon Bedrock.

```terraform
custom = {
  name              = "check_stock"
  permission_policy = { always_ask = {} }
}
```